The MCP Financial Services Interest Group (FSIG), a Model Context Protocol community group, publishes calendar entries for its meetings at least seven days ahead. The meetings are open to all. Two policies apply to them: the MCP Code of Conduct and the MCP Antitrust Policy. Under the latter, competitively sensitive or non-public business information, such as pricing and customer lists, is outside the group's scope.